For a Python variable that Claude defines in one Claude API request to remain bound in the next, the requests must reuse the same code execution container and use programmatic tool calling, in which sandbox code calls the request's other tools. The code execution tool version must also be `code_execution_20260120` or later. This feature is REPL state persistence. It isn't available on Claude Haiku 4.5, where the newer versions act like `code_execution_20250825`.